**The v2 routing rule in the Managed Agents prompt versioning tutorial**

The v2 routing rule in the Claude Cookbook Managed Agents prompt versioning tutorial (April 7, 2026) told a ticket triage agent to send any ticket mentioning API usage, rate limits, quotas or request volume to the api-platform team. The notebook's default model is `claude-sonnet-5-5`. Under the rule, billing accuracy fell from 4/5 to 2/5, while api-platform, auth and dashboard each held at 5/5. The product in the example bills by usage, so its billing tickets also mention API usage, and the rule was too broad for them.